The initial charter of the MCP SDK Working Group, dated 2026-04-28, listed three active work items for the official Model Context Protocol (MCP) SDKs. Support for the 2026-06-30 specification across Tier-1 SDKs was in planning, targeted at 2026 Q3, with per-SDK maintainers as champions. Cross-SDK guidance for stateless transport adoption was in progress, targeted at 2026 Q2, and championed by the WG Leads. The tier review was a recurring quarterly item, also championed by the WG Leads.